A project manager is scheduling the rebuild of a service that records test results, and he asks whether the work ends on the day of the switch. At Anthropic, some work remained. Sachin Malhotra wrote on September 14, 2026 that the redesigned test impact analysis service, which determines which tests run on each code change, needed some fine tuning. Two things had to be sized: the journal and the number of workers. The journal is the record in an in-memory data store to which any listener worker appends the result of a continuous integration (CI) job before moving on. Claude did this tuning largely autonomously. Malhotra reported that the service had remained stable since, and that the redesign project took a single engineer three weeks.